**Q: I need a phase-by-phase checklist for our Claude rollout. What do we do, and what should we see?**

The summary table in Anthropic's guide "Claude for the legal industry" covers three phases. Foundation actions are a security and privilege review, identifying 2–3 champion teams, installing pre-built plugins and connecting 1–2 core systems; expect the first "this saved me an hour" moments. Pilot actions include demoing wins to adjacent practice groups, and the expected signs include measurable time savings and pull from other teams. Scale actions include encoding pilot learnings as firm-wide skills and onboarding the next wave of users. By then, the table expects skills shared across practice areas and declining support tickets for "how do I do this."